The `browser-use-demo` in Anthropic's claude-quickstarts repository, a demo of browser automation with Claude and Playwright, has four key parts. `browser.py` is the main tool and contains all browser actions. `loop.py` is the sampling loop, which makes the API calls and handles the responses. `streamlit.py` is the chat UI. The `browser_tool_utils/` folder holds JavaScript utilities for DOM extraction, element finding and form manipulation.